**Memory settings for a worker built inside a webhook handler**

*My self-hosted Claude Managed Agents setup constructs the worker in a webhook handler. Are memory options only for always-on workers? And is there an `ant` flag for them?*

They apply wherever you construct an `EnvironmentWorker`, and a webhook handler is included. Two options control memory store behavior in self-hosted sandboxes (beta). In Python they are `memory_sync_interval`, the shortest time between two syncs, and `memory_sync_deletions`, which decides whether local deletions are also applied to the store.

The `ant` CLI worker always uses the defaults: a 15-second interval and deletions `"enabled"`. Changing either value requires `EnvironmentWorker` from the Python, TypeScript, or Go SDK.